**Workspace and Claude CLI download**

The workspace and the Claude CLI are downloaded from Anthropic to devices running Claude Desktop on third-party (3P). This describes a deployment on Google Cloud's Agent Platform or Amazon Bedrock that doesn't use the Enterprise Admin Console. With the standard installer, the VM workspace bundle and the Claude CLI binary come from `downloads.claude.ai` at session start. Devices set up with the offline installer don't need this download.